**Q: Ugh, my contract ended, I got removed from the client's Claude Team org, and I'd uploaded a handful of skills that I never shared with anyone or downloaded. Are they gone?**

They aren't deleted. Removing a user from a Claude Team or Enterprise organization doesn't delete the skills that user uploaded to their own account. Skills you uploaded and never shared stay on your account and remain recoverable.

To get them back, have the organization add you again using the same email address as before. Once you're re-added, the skills reappear under Customize > Skills, and you can download them from there. Being added back under that address also restores your previous chats and projects.